**The hover action (browser-use-demo)**

`hover` is an action of the browser tool in the browser-use-demo quickstart, part of the anthropics/claude-quickstarts GitHub repository. It was added to `browser_use_demo/tools/browser.py` on 12/19/25. The action moves the mouse cursor without clicking, and it does so through Playwright's `mouse.move()` API. The demo's changelog describes it as useful for revealing tooltips or dropdown menus, or for triggering hover states.